An event planning app has just gained a "Connect Slack" button. Alice clicks it, the app receives her token, and the developer needs to put it somewhere the planning agent can use. He already has an empty credential container for her.

That container is a vault in Claude Managed Agents (beta), and the token is added to it as a credential. The Ruby SDK method is `client.beta.vaults.credentials.create`. The vault ID is its first positional argument, followed by the keywords `display_name:` and `auth:`.

```ruby
credential = client.beta.vaults.credentials.create(
  vault.id,
  display_name: "Alice's Slack",
  auth: {
    type: "mcp_oauth",
    mcp_server_url: "https://mcp.slack.com/mcp",
    access_token: "xoxp-...",
    expires_at: "2026-04-15T00:00:00Z",
    refresh: {
      token_endpoint: "https://slack.com/api/oauth.v2.access",
      client_id: "1234567890.0987654321",
      scope: "channels:read chat:write",
      refresh_token: "xoxe-1-...",
      token_endpoint_auth: {type: "client_secret_post", client_secret: "abc123..."}
    }
  }
)
```

He keeps `credential.id`, since rotating the token later requires it.